**We use a launcher for Claude Code on our Linux SSH hosts, which have `vm.overcommit_memory` set to `2`. Does it need special handling for Claude Desktop remote sessions?**

It does. With Claude Desktop 18.57950.2 or later, Claude Code may fail to start on a Linux host with that setting. Where `vm.overcommit_memory` is `2`, Claude Desktop sets this variable so that Claude Code reserves less memory:

```
BUN_JSC_structureHeapSizeInKB=524288
```

A launcher on that host has to pass the variable on. If yours runs its own copy of Claude Code, or finds Claude Code by itself, set the variable inside the launcher, and do that before you update that copy of Claude Code.